In Enterprise Frontier Safeguards (EFS), the reach of a key or bucket failure depends on who holds the key or bucket. A failure of the platform's key or bucket affects every customer whose traffic uses it. A failure of a customer's own key or bucket usually affects only that customer. The platform is the business sending its customers' traffic to Claude.